**Letting shell commands and HTTP hooks call your own infrastructure**

A shell command or Claude Code HTTP hook in Claude Desktop on third-party (3P) might need to call your gateway, inference provider, OTLP collector, or `api.anthropic.com`. Each of those hosts has to be listed before such a call is allowed. The list in question might look like a Web Fetch setting, but its reach is wider: it also controls other in-sandbox traffic, including a `curl` request or a `pip install` from the agent's shell. The key to edit is the egress allowlist, `allowedEgressHosts`.